**Workflows show as enabled on my Managed Agents coordinator. Is there anything left for me to do?**

Yes: say when to use them. Dynamic workflows are on by default with the `multiagent_20261001` type in Claude Managed Agents (beta) and are recommended for every team, because a workflow run handles work with many pieces better than a roster of subagents. Name the triggering tasks in the coordinator's `system` prompt, such as reviewing hundreds of documents, cross-checking many sources, or repeating one step across many items. For example: "For a change across many files, start a workflow run that reviews them in parallel." Also give the session a budget, whose amount is in cents ("500" is $5). Set `workflows` to `{"type": "disabled"}` if workflows are unwanted or cost must stay down.